`client.beta.sessions.create` accepts a dream's rebuilt memory store through its `resources` list. A dream is a research-preview Claude Managed Agents job that outputs a reorganized store, which is fully populated once the dream is `completed`. The Python code below picks the entry of type `memory_store` from `dream.outputs` and attaches that store to a new session:

```python
output_store_id = next(
    output.memory_store_id for output in dream.outputs if output.type == "memory_store"
)

session = client.beta.sessions.create(
    agent=agent_id,
    environment_id=environment_id,
    resources=[
        {"type": "memory_store", "memory_store_id": output_store_id},
    ],
)
```